# After the Upload: Where a Claude `file_id` Can Go Next

Uploading is the same first step whichever Claude product will read the file. In the Python SDK, with `client` as the SDK client, the call takes a filename, an open binary file and a MIME type:

```python
uploaded = client.files.upload(
    file=("document.pdf", open("/path/to/document.pdf", "rb"), "application/pdf"),
)
file_id = uploaded.id
print(file_id)
```

The returned file object's `id` is the value that future calls use as `file_id`. From here the routes divide.

**Route 1: the Messages API.** The ID goes inside a content block of type `document`, `image` or `container_upload`. For the PDF above, the block is:

```python
{"type": "document", "source": {"type": "file", "file_id": file_id}}
```

The reference works only on a model that supports the file's type.

**Route 2: the code execution tool.** Within the Messages API, `container_upload` sends a file to this tool. A transit planner might upload a ridership dataset as input, have the tool draw a chart, and download that chart. Traffic is asymmetric: the chart can be downloaded because the tool created it, while the dataset cannot because it was uploaded.

**Route 3: Managed Agents.** This product has two options of its own. The file can be mounted in the session's sandbox, or its `file_id` can be included in a `user.message` event.

**The closed route: back to you.** An uploaded file has `downloadable` set to `false`, and none of the routes above changes that. Keep your own copy of any input that you will need again outside Claude.